# Decision Guide: Which Plugin Component Should a Command Use?

A Claude Code slash command, a Markdown prompt that Claude executes when invoked, can be paired with a plugin's agents, skills and hooks to form powerful workflows. That is the teaching of the command-development skill in the plugin-dev plugin (anthropics/claude-plugins-official), whose advice can be sorted by situation.

**Is the task complex?** Launch a plugin agent. The command should describe the agent's capabilities and point to the plugin resources that the agent uses. In the skill's review example these are `${CLAUDE_PLUGIN_ROOT}/config/rules.json` and `${CLAUDE_PLUGIN_ROOT}/checklists/review.md`, where the variable stands for the plugin's absolute path.

**Does the work call for specialized knowledge?** Use a plugin skill by mentioning its name.

**Does the plugin have hooks?** Hooks execute automatically on tool events, so design the command around them. It can set up state that the hooks will process. It should also record what the hooks are expected to do and tell Claude how to interpret their output.

**Is it a complex multi-step workflow?** Combine agents, skills and scripts in a single command. The same recommendation covers workflows that leverage several plugin capabilities, require specialized analysis or need structured outputs. The skill's example review command declares `allowed-tools: Bash(node:*), Read` and begins with static analysis of its first argument, `$1`, through inline bash:

```markdown
!`node ${CLAUDE_PLUGIN_ROOT}/scripts/lint.js $1`
```

It next launches a code-reviewer agent, then uses a coding-standards skill for validation. Its last phase compiles the findings into a report that follows the template `@${CLAUDE_PLUGIN_ROOT}/templates/review.md`, where `@` marks a file reference.